**Who can create what in a Claude Platform organization**

A Claude Platform organization divides its API usage into workspaces, which separate projects, environments, or teams under one billing account. Two layers of roles decide what a person can create: the organization role, which a member holds across the whole organization, and the workspace role, which is held in a particular workspace.

Creating a workspace is reserved for organization admins. Organization users and organization developers cannot create one, and an admin has to add them to each workspace they work in.

Inside a workspace, three workspace roles carry the right to create API keys: Workspace Limited Developer, Workspace Developer, and Workspace Admin. Members with any of these roles can create two key types in that workspace, personal keys and legacy workspace keys. The Claude Code workspace, which Anthropic creates automatically when a member first signs in to Claude Code with a Claude Console account, is an exception. Claude Code mints a per-user key there at sign-in, and keys cannot be created in it manually from the Console.

Three other kinds of key depend on the organization role. Whether a member can create service account keys, keys for the default workspace, or keys scoped to the organization is determined by that role. A Workspace Developer who cannot create an organization-scoped key should therefore look at their organization role.

The organization role also affects removal. Organization admins automatically receive Workspace Admin access to all workspaces, and organization billing members automatically receive Workspace Billing access. Neither group can be removed from a workspace for as long as they hold those organization roles.